**Q: My Claude Managed Agents sandbox on Kubernetes started without complaint. I heard the worker tests its own network isolation, so does a clean start prove my egress setup is right?**

It proves less than that. In sandboxes installed by the `cma-sandboxes` Helm chart, the worker container checks at start that it cannot connect to the cloud metadata address or to the cluster's API Service address. If it can connect, it refuses to run.

The check covers only those addresses. It does not test the control plane's own endpoint or any other range of yours. Under the default `egress.mode: publicInternet`, keeping sandboxes off the API endpoint and off your ranges outside the blocked private ones depends on what you list in `egress.clusterCIDRs`.